**Q: I'm new to running CI. When people say the merge queue is "having problems," what does that look like? I assumed it only ever meant PRs piling up.**

Piling up is one of several forms. The fictional example merge-queue triage reference in Anthropic's On-Call Kit (anthropics/oncall-kit) lists four symptoms:

- PRs are stuck in the queue and queue depth is growing.
- The queue is moving but slowly, with elevated wait time and roughly normal throughput.
- The queue is empty, yet merges still aren't landing on the target branch.
- One PR is cycling, meaning it is repeatedly evicted and re-queued.

The third case shows why depth alone is not enough: the queue can be empty while changes fail to reach the target branch.